# Code review: a tool loop for the Claude API in Python

This draft sits inside a `while True` loop, after a `client.beta.messages.create` call and after a check that returns on `end_turn`. `tool_functions` maps tool names to Python functions. The comments compare it with the traditional tool calling loop in the Claude Cookbook's programmatic tool calling tutorial (November 24, 2025).

```python
from anthropic.types import ToolUseBlock

if response.stop_reason == "tool_use":
    for block in response.content:
        if isinstance(block, ToolUseBlock):
            result = tool_functions[block.name](**block.input)
            messages.append({"role": "user", "content": [{
                "type": "tool_result",
                "tool_use_id": block.id,
                "content": str(result),
            }]})
```

**Claude's own turn is missing.** The first action in the `tool_use` branch should be `messages.append({"role": "assistant", "content": response.content})`. Tool execution and results come after it.

**Results are sent piecemeal.** The draft writes one user message per tool call. The tutorial fills a `tool_results` list inside the `for` loop and appends it once, as a single user message, ahead of the next request.

**Only one type variant is checked.** The Anthropic Python SDK provides `TextBlock` and `ToolUseBlock` in `anthropic.types`, and `BetaTextBlock`, `BetaToolUseBlock` and `BetaMessageParam` in `anthropic.types.beta`. The tutorial passes both variants to `isinstance`.

**Other stop reasons have no exit.** The tutorial treats every value besides `end_turn` and `tool_use` as unexpected, prints it, and returns the first text block or a fallback string.

```python
from anthropic.types import TextBlock, ToolUseBlock
from anthropic.types.beta import BetaTextBlock, BetaToolUseBlock

if response.stop_reason == "tool_use":
    messages.append({"role": "assistant", "content": response.content})
    tool_results = []
    for block in response.content:
        if isinstance(block, (BetaToolUseBlock, ToolUseBlock)):
            result = tool_functions[block.name](**block.input)
            tool_results.append({
                "type": "tool_result",
                "tool_use_id": block.id,
                "content": str(result),
            })
    messages.append({"role": "user", "content": tool_results})
else:
    print(f"\nUnexpected stop reason: {response.stop_reason}")
    return next(
        (block.text for block in response.content
         if isinstance(block, (BetaTextBlock, TextBlock))),
        f"Stopped with reason: {response.stop_reason}",
    )
```